For an example of a specific Zoom App mode, the repository list in the partner-built Zoom plugin for Claude (in Anthropic's `knowledge-work-plugins`) offers a matching official sample. Collaborate Mode is shown through a text editor in `zoomapps-texteditor-vuejs`. Immersive Mode appears twice: with the Layers API in `zoomapps-customlayout-js`, and combined with Camera Mode in `zoomapps-cameramode-vuejs`. Anyone who wants to see a Zoom App run serverless on Firebase can turn to `zoomapps-serverless-vuejs`, another Zoom Apps SDK sample by Zoom.